Choosing between Amazon Bedrock and Claude Platform on AWS also decides whether Anthropic's record of human access to content is available. Bedrock is operated by a partner, so its own transparency controls are the ones to consult. The other route, Claude Platform on AWS, produces a record when Anthropic staff view covered content. Read it from the Compliance API, since AWS CloudTrail does not hold it. The feature behind these `anthropic_access` events is Access Transparency.